Setup tokens on an MCP tunnel in Claude Enterprise carry power over the tunnel's certificate authorities (CAs). For as long as such a token remains unrevoked, the person holding it can add a CA or revoke one. Revoking the token ends that ability but doesn't undo an addition: a CA that was added with the token stays active afterward, which is why the leak response goes on to check the certificates.